**Four beliefs about self-hosted sandbox credentials, corrected**

These corrections apply to Claude Managed Agents (beta) when each session runs in its own self-hosted sandbox. Two credentials are involved. The environment key covers a whole environment. The work item's secret is issued by Anthropic for one session.

*Belief: `--on-work` only changes where the session runs.* It also moves a responsibility. Plain `ant beta:worker poll` claims and runs sessions in a single process and hands the secret along by itself. With `ant beta:worker poll --on-work ./spawn.sh`, the work item arrives as JSON on your script's standard input. The script has to extract the `secret` field and set it as `ANTHROPIC_WORK_SECRET` for that session's sandbox and no other:

```bash
ANTHROPIC_WORK_SECRET="$(jq -r '.secret // empty')"
export ANTHROPIC_WORK_SECRET
```

*Belief: variables given to the worker are hidden from the agent.* The agent's commands can read the worker's environment variables. Pass in a limited set, and leave the environment key out, because it opens every session in the environment.

*Belief: an error that names the environment key is asking for the key.* A worker that has neither a usable secret nor an environment key exits with that error and runs no tool calls. Adding the key is the wrong fix. Confirm the worker's version, and confirm that the secret arrives in the sandbox.

*Belief: any worker release can run on the secret alone.* The sandbox needs `ant` CLI 1.32.0 or later (1.33.0 to use memory stores), Python SDK 1.5.0 or later, TypeScript SDK 0.125.0 or later, or Go SDK 1.72.0 or later. An older worker fails with the same error about the environment key and likewise runs no tool calls.